**The final prompt: step 6 of RAG**

The final prompt is the last step of the retrieval-augmented generation (RAG) pipeline in Claude Academy's "Building with the Claude API" course. It combines two things, the user's question and the most relevant text chunk that the vector database search retrieved, and it is sent to Claude for a response. The chunk was selected by semantic similarity between its embedding and the query's embedding, and inside the prompt it serves as context for generating an accurate answer.